**Lifetime of a Zoom authorization code**

A Zoom OAuth authorization code is the temporary code issued when the user clicks "Allow", and the app trades it for an access token and a refresh token. It expires after 5 minutes. If the exchange does not happen within that time, Zoom returns error 4733, "Invalid authorization code", and the user must re-authorize the app. These details are given in the token-lifecycle guide of the partner-built Zoom plugin in anthropics/knowledge-work-plugins.